**Q: How can I keep my MCPB bundle from installing on an old host, the wrong OS or an outdated runtime?**

Add a `compatibility` block, which gates installs in an MCPB v0.4 manifest. MCPB is the packaging format for local stdio MCP servers. The block has three fields. `claude_desktop` is a semver range such as `">=1.0.0"`, and the install is blocked if the host is older. `platforms` is an OS allowlist that must be a subset of `["darwin", "win32", "linux"]`. `runtimes` lists required runtime versions, for example `{"node": ">=20"}` or `{"python": ">=3.11"}`.

```json
"compatibility": {
  "claude_desktop": ">=1.0.0",
  "platforms": ["darwin", "win32", "linux"],
  "runtimes": { "node": ">=20" }
}
```

The `compatibility` block itself is an optional top-level field.